`POST /v1/oauth/token` is the Claude API endpoint where an Azure workload trades one credential for another under Workload Identity Federation (WIF). The workload presents a JSON Web Token (JWT) issued by Microsoft Entra ID. In return it receives an Anthropic access token that is short-lived and has the form `sk-ant-oat01-...`. The workload then calls Claude with that Anthropic token.